**Finding out what Claude did to a file in the code execution sandbox**

To show a diff of an edit Claude made with the Claude API code execution tool, read the diff-format `lines` field together with `old_start`, `old_lines`, `new_start` and `new_lines`. They arrive in a `text_editor_code_execution_str_replace_result`. Whether a create operation hit a file that already existed is answered by `is_file_update`, the field of `text_editor_code_execution_create_result`. What Claude saw when viewing a file is described by `file_type`, `content`, `num_lines`, `start_line` and `total_lines`, which belong to `text_editor_code_execution_view_result`.

```json
{
  "type": "text_editor_code_execution_create_result",
  "is_file_update": false
}
```